# Troubleshooting OpenTelemetry Spans for Claude API Calls in Python

These checks cover Python applications that trace Claude API calls with OpenTelemetry, where a span records one operation and a tracer provider creates spans.

**An Anthropic SDK call produced no span.** Check the order of startup code. A client that relies on the registered provider needs `trace.set_tracer_provider(provider)`, from the `opentelemetry` package, to run before the first call that should be traced. Next, look at the constructor. The `open_telemetry` argument of `Anthropic(...)` takes either a dict (with keys such as `tracer_provider`, `traces` and `conversation_id`) or `False`, and a client given `False` has spans turned off.

**One call needs a conversation ID.** Set it on a copy of the client and send the request through the copy, unpacking the current settings first:

```python
message = client.with_options(
    open_telemetry={**client.open_telemetry, "conversation_id": "conv_42"}
).messages.create(
    model="claude-opus-5-6",
    max_tokens=1024,
    messages=[{"role": "user", "content": "Hello, Claude"}],
)
```

**API spans from SDK calls are not under the application's span.** Confirm that the call executes inside that span. When it does, the application span holds the SDK span, and the SDK span holds the API span.

**API spans from raw HTTP requests are disconnected from the trace.** A request made without the Anthropic SDK, whether by hand or through another client, links to your trace through a `traceparent` header carrying the active span's trace context. Add it with the propagator while your span is active:

```python
import os

from opentelemetry.trace.propagation.tracecontext import TraceContextTextMapPropagator

headers = {
    "x-api-key": os.environ["ANTHROPIC_API_KEY"],
    "anthropic-version": "2026-10-21",
    "content-type": "application/json",
}
TraceContextTextMapPropagator().inject(headers)  # adds traceparent for the active span
```

Send the request with this same `headers` dict.